**Q: The `md5` in the Compliance API's generated-file metadata should be the same string as the `Content-MD5` header on the download, right?**

No, they use different encodings and are defined over different things. In the Claude Compliance API, the `md5` field of `GeneratedFileRetrieveResponse`, the metadata object for a file the assistant created via tool use, is the lowercase hex MD5 of the stored file. It is null when no stored hash is available.

The `Content-MD5` header comes from the sibling download endpoint:

```
GET /v1/compliance/apps/chats/generated-files/{claude_gen_file_id}/content
```

That header is base64-encoded per RFC 1864 and is computed over the exact served bytes. Comparing the hex field and the base64 header as raw strings is therefore not a valid check.